**Where a Claude Desktop 3P user's model list comes from**

To trace the models that a user in several groups sees, first find the origin of that user's connection to the inference provider. A permission policy with its own connection brings every model setting along with it, so other policies contribute none. When the connection has no such origin, go setting by setting down the ranked policies in the Enterprise Admin Console, take the first that sets each one, and fall back to the organization-wide settings. Entries in the organization-wide **Disabled models** list still hold in both cases.